**Revoke** appears in the three-dot menu of each token on an MCP tunnel's page in claude.ai. When removing a tunnel in Claude Enterprise, an Owner (Owner or Primary Owner) selects it for every token listed under **Connect tokens** and under **Setup tokens**, and only then archives the tunnel. The separate action is needed because archiving doesn't revoke tokens.